One paragraph states what was researched, gives the key findings at a glance and delivers the bottom-line takeaway. That paragraph is the Executive Overview, the first of the summary requirements that Claude follows when the `/summarize` slash command runs in the research-agent demo, a multi-agent research system in Anthropic's GitHub repository anthropics/claude-agent-sdk-demos.